A lab technician, Hana, exposes instrument logs to an AI assistant through a server she wrote. To avoid errors, she made it return an empty list whenever a log cannot be found. Now nobody can tell a mistyped log name from a log that has been created but holds nothing yet.

The Model Context Protocol (MCP) forbids this shortcut. In specification version 2026-07-28, servers MUST NOT return an empty `contents` array for a non-existent resource, a resource being data that a server shares under a unique URI. The reason is ambiguity: an empty array could mean that the resource exists but has no content, or that it does not exist at all.

When a client's `resources/read` request names a log that is absent, Hana's server MUST instead return a JSON-RPC error with code `-32602` (Invalid Params). The mistyped name then shows up as an error that the client can recognize.